**Directory: which ABC Legal agent handles which job**

ABC Legal, a U.S.-based legal document delivery company, gives each of its Claude Managed Agents a name, an owner and a single job. The fleet grew from the company's 15-person steering committee, whose members all had working agents within a week and went on to train their own teams. Roughly 50+ agents were running within a month. According to Anthropic's customer story of August 17, 2026, an agent now covers most stages of the legal filing process and the operations around it.

**A new job arrives.** The job-verification agent checks it against the courts. Using a browser on the court's website, it confirms proper filing of the hearing or case and that it is occurring on the stated date, then adjusts the job, flagging jurisdictions, courts and statute-of-limitations timeframes.

**A hearing needs an attorney.** The Attorney Coverage Agent checks availability, sends emails and reads replies on availability and pricing, so that a coordinator can confirm coverage.

**A court rejects a filing.** The eFiling Rejection Diagnoser fires automatically, reads the job details, checks that court's rules and posts a diagnosis to Slack in about a minute. The same work once took hours of an employee's day.

**A remittance email needs processing.** The AR-remittance agent parses it, builds the NetSuite payment-application file, posts it to Slack for one-click approval and then imports it.

**An engineering ticket needs accounting treatment.** A daily agent renders a capitalize-or-expense verdict.

**The ads channel needs review.** A Google Ads analyst posts a recommendation each week for the channel lead.

**A pull request is opened.** The AI Code Reviewer covers every one across four codebases, using multi-model analysis to find security bugs, performance regressions and committed credentials. Engineers hold their merges until it has reviewed.